Can a project on the `anthropic` Python SDK 1.x still send a prompt string to `/v1/complete` through the SDK's completions method? It cannot, because version 1.x removed that method, `client.completions.create()`. Annotations that name the `Completion` types have to change as well, since those types are gone, and so are the two constants that marked turns in the prompt, `anthropic.HUMAN_PROMPT` and `anthropic.AI_PROMPT`. The removal also covers `AnthropicBedrock`. The method to call in place of every such Text Completions request is `client.messages.create()`.